To learn whether an eval for a Claude application hands out points for surface patterns, grade something that makes no attempt at the task. One option does nothing (a no-op), and another always gives the most frequent label (a majority-class baseline). A score far better than chance from either one shows that the eval can be partly passed without solving anything. Features of this kind, for example the order of answer options or telltale keywords, are called annotation artifacts.